**Matching a Need to Claude Cowork: Three Cases**

The Claude product lineup includes Chat in Claude.ai, the API, Claude Code, and Claude Cowork. These cases show where Cowork fits and where one limit applies.

**Case 1: An analyst wants finished research without steering each prompt.**
Cowork fits. It carries Claude's agentic capabilities into Claude.ai and the Claude Desktop app for knowledge work beyond coding. Where a sequential exchange handles prompts one by one, Cowork executes a complex, multi-step task for the user. The analyst delegates the job and comes back to synthesized research. Formatted documents and organized files are other typical deliverables.

**Case 2: An operations team wants recurring, governed work across its existing tools.**
Cowork fits here as well, because of the combination that distinguishes it for enterprises. Scheduled tasks run on a cadence. Plugins provide repeatable workflows, and the organization can curate and govern them. Connectors reach tools the team already uses, such as Slack, Google Workspace, and M365. Local file access completes the set, and it requires the desktop app.

**Case 3: A member on a Team or Enterprise plan wants computer use.**
A task started with the "Cowork" option is the wrong place for it. On those two plans, computer use functions in Claude Code and in chats in the unified Claude experience, the Enterprise offering that brings Chat and Cowork together. The feature is in beta, the organization must turn it on because it starts off, and some compliance settings rule it out.